`absent-is-not-zero.md` is a guidance file shared across Anthropic's Claude for Manufacturing plugin, which lives in the GitHub repository anthropics/claude-plugins-official. It names cross-system timestamp alignment, meaning whether times recorded by different plant systems line up with each other, as "the highest-risk correctness issue in this build." The file treats time as a correctness problem and not a formatting one. Its reason is that a misaligned timestamp is "a hole that looks like a value."